To draw attention to significant events at a company, a newsletter written by Claude ideally carries many links. Good targets are highly relevant Google Drive documents and prominent Slack posts from announce channels and from executives; company-wide emails may perhaps be referenced too. This link-heavy approach is recommended by company-newsletter.md, a guide in the internal-comms skill that Anthropic publishes in its anthropics/skills GitHub repository.